**Q: My understanding was that `program_error` means an exception in the workflow's code and nothing else. Is that too narrow?**

Yes. In Claude Managed Agents (beta), a dynamic workflow run ends with `result.error.type` `program_error` in three situations. The workflow's code failed. The workflow let a failure on one of its threads, or a failure in creating a thread, end the run. Or the workflow broke a rule for workflows that is not a limit.

That last qualifier matters, since limits are reported under other types. A run whose lifetime passed gets `timeout_error`, a run over its thread limit gets `thread_limit_error`, and a run over one of the server's further limits on a workflow gets `unknown_error`. All of these appear on `workflow_run.status_ended` with `result.type` set to `"error"`.